The desktop extension allowlist is an organization setting that manages which desktop extensions an organization's members can use in Claude Desktop. It is available to Owners and Primary Owners of Team and Enterprise plans. An Owner finds it under Organization settings > Connectors, on the "Desktop" tab, turns it on there, and adds the extensions that the team should have access to.